**Which plan and key scope per-user analytics needs**

A Claude Enterprise plan and an API key scoped with `read:analytics` are what an organization needs before it can pull activity metrics for its individual users through the Claude API. An organization on another plan does not have this per-user report, and a key that lacks the scope does not meet the requirement. These conditions belong to List User Activity, which is served at `GET /v1/organizations/analytics/users`.